A procurement analyst adds up the per-repository costs shown for the company's automated pull request reviews, planning to charge each department its share. The total does not match what she expected after the company's discount and credits.

The mismatch follows from how Claude Code Review builds the **Repository breakdown** table on its analytics dashboard at claude.ai/analytics/code-review. Costs in that table are estimated at list price, before any discounts or credits are applied. They also include only reviews that Claude posted on a pull request.

The table therefore suits comparing one repository with another, but its sum is not the invoiced amount. For the chargeback, she should take the invoice-accurate total from the Anthropic bill, where Code Review costs appear, and treat the per-repository figures as list-price estimates.